**`claude_project_file_access_failed`**

`ClaudeProjectFileAccessFailed`, with type `claude_project_file_access_failed`, is an activity in Claude's Compliance API feed (`GET /v1/compliance/activities`) that records a failed attempt to access a file in a Claude project. It has two required ID fields. `claude_file_id` is the tagged ID, meaning a prefixed identifier such as "claude_file_01HX...", of the file that the request tried to access. `claude_project_id` identifies the project.